**Worked example: a Code Mode session after updating to Claude Code 2.1.328**

Consider a developer who uses Code Mode, in which Claude runs scripts that make tool calls, and who works in auto mode. The project has two hooks: a UserPromptSubmit hook that earlier versions ran on scripts' output, and an `mcp_tool` hook.

The first script starts a shell command. Version 2.1.328 displays that command and its output while the script is still running. Partway through, the script makes an edit that changes nothing, and the script carries on, because such an edit no longer stops it. When it ends, the 0.75 second pause that used to follow most scripts in auto and bypass-permissions modes is gone. The session also spends fewer tokens, since the release shortened Code Mode's tool descriptions.

Next the developer notices that the UserPromptSubmit hook did not run on the script's output. This is the intended behavior in 2.1.328, and making it a managed hook would not help, because managed UserPromptSubmit hooks are skipped on scripts' output as well. If the hook's job was to redact that output, the replacement is a PostToolUse hook that uses `updatedToolOutput`.

Finally, the developer wants the action to stop whenever the `mcp_tool` hook's own call fails. Command and HTTP hooks already had a setting for this, and 2.1.328 added it for `mcp_tool` hooks:

```json
"onFailure": "block"
```

From then on, a failed call by that hook blocks the action.